**I remember the Datadog connector for Claude having several metric tools but just one for monitors. Do I have that right?**

You do. The Datadog connector on Claude's marketplace lists three metric tools and a single monitor tool. The metric tools are `get_datadog_metric`, `search_datadog_metrics` and `get_datadog_metric_context`. The monitor tool is `search_datadog_monitors`, and it is the only one of the connector's 24 tools with monitors in its name. When typing the names, watch the endings: the two get tools use the singular "metric", while the search tools use the plurals "metrics" and "monitors".